# Two Ways of Handling a Close Event in the Zoom Plugin's WebSocket Reference

The connection reference in the Zoom plugin's websockets skill (partner-built, in Anthropic's knowledge-work-plugins repository) shows two `close` handlers. One belongs to a short error-handling example and uses a `switch` on the close code. The other belongs to the complete `ZoomWebSocketClient` class and uses a single test.

| Close code | Error-handling example | `ZoomWebSocketClient` |
|---|---|---|
| 1000 | Logs a normal close | Does not reconnect |
| 1001, 1006 | `scheduleReconnect()` | `reconnect()` |
| 1008 | Auth error: `refreshTokenAndReconnect()` | `reconnect()` |
| Any other | Logs an unexpected close, then `scheduleReconnect()` | `reconnect()` |

The short example distinguishes four cases and gives 1008 its own path. The class asks only whether the code is 1000:

```javascript
this.ws.on('close', (code, reason) => {
  console.log(`Disconnected: ${code}`);
  this.stopPing();
  if (code !== 1000) {
    this.reconnect();
  }
});
```

Its `reconnect()` method applies exponential backoff, meaning that the wait doubles with each attempt. The first delay is 1 second and the ceiling is 30 seconds.

```javascript
reconnect() {
  const delay = Math.min(1000 * Math.pow(2, this.reconnectAttempts), 30000);
  this.reconnectAttempts++;
  console.log(`Reconnecting in ${delay}ms...`);
  setTimeout(() => this.connect(), delay);
}
```

Token renewal in the class runs on a timer. A refresh is scheduled 5 minutes (300000 ms) before the access token expires. At that point `refreshToken()` obtains a new token, calls `close(1000)` on the existing socket and runs `connect()` itself. Because both `refreshToken()` and `disconnect()` close with code 1000, neither of these deliberate closes sets off the automatic reconnect.

The two versions agree about `error` events. In the short example, `ws.on('error')` does nothing except log, and a comment gives the reason: "The 'close' event will follow, handle reconnection there". The class's `error` handler likewise just logs `error.message`.